**The streaming request as a rollout test for a Claude Code LLM gateway**

A streaming request is the first test when verifying an LLM gateway rollout for Claude Code. One such request exercises three things together: the endpoint, streaming pass-through, and model routing. Send it from a developer machine and not from the gateway host, because only then does the test cover the network path that developers use. A single run isn't enough when the gateway routes several models; repeat the request for each model name.